An IT technician at a community college is preparing lab laptops for a workshop on generating spreadsheets and slides with Claude. The instructor has sent only a repository link, and the technician needs to know what must be in place before students arrive.

The workshop uses the Claude Skills Cookbook, in the `skills/` folder of Anthropic's anthropics/claude-cookbooks repository, a guide to Skills, the packages of instructions, code and resources that give Claude specialized capabilities. It lists three prerequisites. The first is Python 3.8 or higher. The second is an Anthropic API key, which can be obtained at console.anthropic.com and is later placed in a `.env` file as `ANTHROPIC_API_KEY`. The third is Jupyter Notebook or JupyterLab, since the lessons come as three notebooks; either of the two tools satisfies the requirement.